A mapping company's script matches every identity in the Claude token report against the service accounts that the team set up, and it flags one leftover as a possible intruder. The ID starts with `svac_`, and nobody remembers creating it. The company does run Claude Managed Agents sessions to tidy its place-name data.

That detail can explain the mismatch. In the usage report of the legacy Usage and Cost API (`/v1/organizations/usage_report/messages`, for Claude Console organizations), usage from some Claude Managed Agents sessions is reported under an Anthropic-managed service account with an ID of the form `svac_...`. This account is not listed with the service accounts that an organization creates, so a lookup against that list finds no match. The script should allow for such an entry. It covers some Managed Agents sessions, not necessarily all of them.